**Reusing Zoom GET responses for 60 seconds**

Repeated GET calls to the same Zoom API path can be answered from memory. Data is saved with a timestamp in a `Map` keyed by path, and a later call reuses it if its age is below the time-to-live, which defaults to 60,000 ms.

```javascript
const cached = cache.get(path);
if (cached && Date.now() - cached.time < ttlMs) {
  return cached.data;
}
```

Otherwise a fresh request runs and `cache.set(path, { data, time: Date.now() })` stores the result. The partner-built Zoom plugin's rate-limiting guide (anthropics/knowledge-work-plugins) recommends this practice and calls the function `cachedGet(path, ttlMs = 60000)`.